**Code review: a strict frame parser for Inference hooks**

A pull request adds parsing to a Python AI security server, the HTTPS service that returns allow or deny verdicts for Inference hooks (Claude Enterprise organizations only). Here `frame` is the parsed request body and `known_types` is the set of event types that the server handles.

```python
def precheck(frame, known_types):
    if frame["type"] not in known_types:
        return 400, None
    if frame["actor"]["type"] != "user":
        return 400, None
```

**Unknown top-level `type`.** The first 400 is wrong. A new event type still needs a verdict, and an error status counts as a webhook failure, which trips the circuit breaker if sustained. Return an allow:

```python
    if frame["type"] not in known_types:
        return 200, {"action": "allow"}
```

**Consequence for files.** With this fallback, a server lacking file frame rules lets every file through. Ship those rules before an Owner enables **Check files**.

**Actor check.** Remove the second 400. `actor` is a union whose discriminator is `type`. Today `"user"` is the sole kind sent, but others may follow, and a future kind promises nothing except the `type` field. A label of unrecognized type carries the same minimal guarantee, so avoid assuming other fields on either.

**Wider rule.** Nothing unrecognized should cause a rejection. The rest of the parser should skip unknown fields at any depth, unknown `metadata` keys, new `source.application` values, content blocks and labels of unfamiliar `type`, and messages whose `role` is neither `user` nor `assistant`.

**One exception.** The contents of a tool's `input` are arguments, not protocol fields. The scanner must inspect them even when the names are unfamiliar.